Rows written under an earlier version of the quality register record contract still get read by the claude-for-manufacturing plugin's Quality Register page. The page takes in the fields it knows and handles everything else as absent, following the contracts README in anthropics/claude-plugins-official, where the rules shared by all of the plugin's handoff contracts are kept. What identifies such a row is an older value in its `contract_version` field.